The RBAC Groups API, part of the beta organization endpoints of the Claude API, is offered to Claude Enterprise organizations and to no others. That restriction covers Update RBAC Group, the endpoint at `POST /v1/organizations/rbac_groups/{rbac_group_id}` that changes a group's name. An organization that is not on Claude Enterprise therefore cannot use this endpoint to rename an RBAC Group.